Choosing latency and tool-call count while skipping output length, when setting up a Claude app eval through `/claude-api build-eval`, yields columns for the first two measurements and none for the third. That is the whole effect of the choice: it decides what is shown, and `model` and `usage` continue to be logged for each case regardless. The chosen measurements, known as side-channel metrics, are saved in `_state.json` as `perf_fields`.